Validation rules in Workload Identity Federation (WIF) on Claude Platform are the constraints Anthropic places on federation settings and on incoming tokens. WIF lets a workload exchange a JWT from its identity provider for a short-lived Anthropic access token. Anthropic enforces the rules at two points. The first is when you create or update an issuer or a federation rule. The second is at exchange time, when Anthropic verifies the JWT sent to `POST /v1/oauth/token`.